Three days into a company-wide poll about Claude, the customer support manager asks Amir, an Owner of the organization, what her team has said so far. Amir assumed he had to wait for the closing date.

He doesn't, because results of Claude surveys aggregate while the survey is live. Opening the survey from Analytics > Surveys shows total responses and the response rate, the split between Cowork and chat responses, and bar charts for multi-select questions. It also shows a feed of written responses, each tagged by group, surface, and date. Amir filters the feed by the support team's group and reads only that department's comments.

Surveys, which put short questions to users inside Claude, are in beta for Enterprise plans. Organizations that use customer-managed encryption keys (CMEK) can't use them while the beta runs.